# Support desk playbook: "Claude stopped answering for our company"

Use this playbook when a customer of your product reports refused requests and your product tags Claude API calls with that customer's user profile ID (`uprof_`).

**Background for agents.** Anthropic may place a restriction or a ban on a single user profile. Either is called an enforcement action. As long as it stays open, some or all inference requests bearing that ID can be refused, while traffic for your other customers is unaffected.

**Step 1: look it up.** For one ticket, retrieve the profile with `GET /v1/user_profiles/{id}`. If several tickets arrive together, list profiles with `enforcement_status[]=restricted` and `enforcement_status[]=banned` to see everyone with an open action. On Claude Platform on AWS, the enforcement fields don't always report actions.

**Step 2: answer according to `enforcement_status`.**

| Value | What it means | What to keep in mind |
|---|---|---|
| `banned` | A ban is open. Anthropic no longer serves the customer where the ban applies and has no plan to resume there. | Don't promise a date or a fix. A ban never has an end date, and the customer can't clear it. |
| `restricted` | At least one action is open, and none is a ban. Service is limited until the restriction ends. | Some requests might still succeed. A restriction with an end date might cover only some models, and you don't need to stop serving the customer. |
| `unrestricted` | The profile shows no open action. | Anthropic can still refuse a request for a reason these fields don't display. |

**Step 3: escalate with identifiers.** A question to Anthropic about a refused request should carry that request's ID along with the user profile ID.